**The `listen` section of `gateway.yaml`**

`listen` tells the Claude apps gateway where to accept connections. It takes `host`, `port` and `public_url`, an optional `tls` block with `cert` and `key` paths, and `trusted_proxies`, which lists your proxy's source ranges. Leave the `tls` block out when the gateway runs behind a TLS-terminating ingress.

```yaml
listen:
  host: 0.0.0.0
  port: 8080
  public_url: https://claude-gateway.internal.example.com
  # tls:
  #   cert: /certs/gateway.crt
  #   key: /certs/gateway.key
  # trusted_proxies:
  #   - <your-proxy-source-ranges>
```